A library's book-finder chatbot seems to deliberate more than simple shelf lookups deserve. Its developer wants to change the amount of reasoning and have evidence that the change did something.

For a Claude API agent with adaptive thinking, enabled by `thinking={"type": "adaptive", "display": "summarized"}`, effort is the setting to adjust in order to change how much Claude thinks. Token counts are the way to judge the result, since the printed summaries don't reveal the cost.

The developer can run a few typical patron questions and record two totals per turn. In the Python SDK, `response.usage.output_tokens` gives all output, and `response.usage.output_tokens_details.thinking_tokens` gives the thinking part, read after checking that the details exist. Both are summed over every request in the turn. After adjusting effort, the developer runs the questions again and compares the new counts with the old.